**Decision guide: HELD or SENDABLE?**

Each supplier email drafted by the `supplier-quote-request` skill in the Claude for Manufacturing plugin carries one of two labels. These questions decide which label applies and how the reason is shown to the buyer.

**Is the document the RFQ package rather than an email?** Then HELD does not apply. The request-for-quote package always keeps the header `=== SUPPLIER RFQ PACKAGE — SENDABLE ===`, because the buyer releases it at its own gate and anything missing from it is listed outside it.

**Is any of these true for the email?**
- No contact address is on file for the supplier.
- The released package has no response due date.
- The drawing revision is not verified.
- The supplier is not confirmed approved for the process, and the buyer has made no requalification decision.

One is enough to hold the draft. It still passes through the same outbound check and is emitted under `=== SUPPLIER EMAIL — HELD — <supplier> ===`. Chase and restatement drafts are handled likewise (`SUPPLIER CHASE — HELD`). Where the address is missing, the draft shows `[recipient: not on file]` and never an invented address.

**Is none of them true?** Only then is the email marked `SENDABLE`. The word means ready for the buyer to send, and never that anything was sent.

**Does the condition hold every draft, or only some?** A condition common to all drafts is stated once, in a notice above them. Each draft then has one short status line above its block, which adds any condition belonging to that supplier alone. Supplier-specific conditions stay beside the drafts they affect and out of the shared notice. Moving a condition into the notice never makes a draft look cleared, since each held draft still says it is held.